**A matching beta name does not mean a matching way to send it**

Code that passes a beta correctly on one Claude platform may not do so on another. Among the Claude API, Claude Platform on AWS, Amazon Bedrock, Google Cloud Vertex AI and Microsoft Foundry, the delivery method has to be looked up for the target and never assumed. This applies to the betas for preserved thinking, the feature of models such as Claude Opus 5.5 that ties each `thinking` block to its conversation. Wherever offered, names like `thinking-binding-controls-2026-08-01` are identical, while the way each platform takes them differs.